**Context ledger: what twelve installed Agent Skills occupy**

An analyst's assistant built on the Claude API with `claude-opus-5-5` has twelve Agent Skills installed. Each one supplies workflows, context and best practices for a single domain, which is how Skills turn a general-purpose agent into a specialist. This ledger tracks what sits in the context window and what stays on disk.

**Where the material lives.** Claude operates in a virtual machine with filesystem access. Every Skill is a directory there, holding instructions, executable code and reference materials, arranged the way an onboarding guide for a new team member would be. That filesystem is what lets Skills do more than prompts alone.

| Moment | In context | Still on the filesystem |
| --- | --- | --- |
| Startup | Twelve names and twelve descriptions | All instructions, code and references |
| A request that matches no Skill | The same twelve names and descriptions | The same material |
| A request that triggers one Skill | The metadata plus that Skill's instructions | The bodies of the other eleven |
| A multistep task combining two Skills | The metadata plus both Skills' instructions | The bodies of the other ten |

**Reading the first row.** At startup, `claude-opus-5-5` receives each Skill's YAML frontmatter in the system prompt as discovery information. An untriggered Skill contributes its name and description and nothing else, so a large library of Skills carries no context penalty.

**The principle behind the table.** This staging is called progressive disclosure. A Skill can hold three types of content, and each type loads at its own time. Level 1, the metadata, is the only one that is always loaded. The rest arrives when it is needed instead of consuming context upfront.